**Stranded storage after sandbox deletion**

Volumes and Secrets can outlast the sandboxes they belonged to if their owner references are left on the old API version. So, in every self-hosted Claude Managed Agents environment's namespace on GKE, find the PVCs, Secrets, pods and Services whose first owner reference says `agents.x-k8s.io/v1alpha1` and patch each:

```bash
kubectl -n cma patch "$object" --type=json -p '[{"op":"replace","path":"/metadata/ownerReferences/0/apiVersion","value":"agents.x-k8s.io/v1beta1"}]'
```

Secrets are excluded if an admission policy rejects edits to them; you then remove the Secrets starting with `<sandbox-name>-nonce` whenever a sandbox from before the move is deleted, otherwise its session gets no new sandbox. This is step 6, "Update owner references."